Whether a custom template serves as an approval, denial or pend letter depends on what the file is called. A name containing "pend" or "pending" marks a pend letter, one containing "denial" or "deny" marks a denial letter, and one containing "approval" or "approve" marks an approval letter. Six keywords across three letter types make up the matching rule that the Prior Authorization Review skill, from the anthropics/healthcare repository, applies when it searches its templates folder.